# From ground rules to delegated workflows

The Claude Academy course AI Fluency for Scientists (beta) describes several things a scientist needs when working with an AI. Three of them are a plan, context and a way to delegate.

The plan comes first. In "Lay the groundwork", scientists are advised to settle two matters before giving an AI any of their work: how they will collaborate with it, and what data they feel comfortable sharing with it. Learners finish this part with an understanding of different approaches to collaboration and with their own rules for what to share.

Context is the subject of "Give AI the context and goals it needs". The course observes that AIs tend to produce generic answers unless they know something about your work. This part therefore covers what an AI needs to know in order to be helpful, and how to make that knowledge persist from one session to the next. It ends with an AI that already knows the learner's research, methods and goals, along with five experiments to try with it.

Delegation is treated in "Learn to work agentically", where working agentically means handing over a whole workflow. The contrast is with a chat. In a chat the scientist directs every step, so the AI saves time only while the scientist is present. Handing over a workflow raises a new question, which is whether the result can be trusted, and the course teaches how to answer it. Two things come out of this part: a tested skill that does a portion of the learner's work the way the learner would, and an agent that reports on the learner's field every week.